Writing a runbook for her fleet, a site reliability engineer needs to list every moment when a session is let go and whether its cleanup script finishes first. She runs Claude Code self-hosted runners (public beta on Team and Enterprise plans), and the script is the `post-session` hook.

On v2.1.236 or later, a session that is idle after a turn or timed out at startup is released after the hook completes, while a session waiting on a user prompt is released before the hook runs. These rules apply whenever the runner releases a session:

- at the idle timeout
- at the `--retire-at` time
- at a session's `--kill-session-after-min` limit, on a runner on v2.1.260 or later

Shutdown gets its own runbook entry. During a `SIGTERM` drain, the runner holds the session lease until the hook finishes.